# HTTP types at the boundary of `anthropic` Python SDK 1.x

The Python SDK for the Claude API exposes its HTTP layer in a handful of places. In 0.x that layer was `httpx`; in 1.x it is `httpx2`, a maintained fork with the same classes and behaviour. Two groups of names are affected: objects that the SDK gives to your code, and type names that the SDK used to re-export.

## Objects the SDK gives you

Each of these is an `httpx2` type in 1.x:

| Where | What |
|---|---|
| Errors | `APIStatusError.response`, `APIConnectionError.request` |
| Raw and streaming responses | `.http_response`, `.headers`, `.url` |
| Event hooks on your `http_client` | the `request` / `response` arguments |
| Low-level `client.get/post/...` methods | `cast_to=httpx.Response` |

The attributes are identical to those of the old types, so code that merely reads them is unaffected. Edits are confined to code that names a type: `isinstance` checks and annotations mentioning `httpx.Response`, `httpx.Request`, `httpx.Headers` or `httpx.URL`.

```python
# 0.x
import httpx

def is_http_response(value) -> bool:
    return isinstance(value, httpx.Response)

# 1.x
import httpx2

def is_http_response(value) -> bool:
    return isinstance(value, httpx2.Response)
```

## Names no longer re-exported

A re-export is a name that the SDK made importable from its own package. Version 1.x dropped four, and their replacements come from `httpx2`:

| Removed | Replacement |
|---|---|
| `anthropic.Transport` | `httpx2.BaseTransport` |
| `AsyncTransport` (from `anthropic._types`) | `httpx2.AsyncBaseTransport` |
| `anthropic.ProxiesTypes` | `httpx2.Proxy` or a proxy URL string |
| `ProxiesDict` (from `anthropic._types`) | `httpx2.Proxy` or a proxy URL string |

Other re-exports are unchanged and already built on `httpx2`: `anthropic.Timeout`, `anthropic.DefaultHttpxClient`, `anthropic.DefaultAsyncHttpxClient` and `anthropic.DefaultAioHttpClient`.